**Q: I coordinate small groups at my church and I'm new to all this. If I connect Planning Center to Claude, which tools have to do with groups?**

Five tools in the Planning Center listing in the Claude marketplace carry the `groups_` prefix:

- `groups_event_attendances`
- `groups_events`
- `groups_group_types`
- `groups_memberships`
- `groups_search`

Going by their names, two concern events (the events themselves and attendance at them), one concerns group types, one concerns memberships, and one is a search. They make up five of the listing's 24 tools, and the remaining nineteen begin with `people_`. Because you connect with your own Planning Center account, Claude sees only what your permissions there allow.